Collecting a customer's registered bucket IDs into a Python list takes one call and one loop on a platform that uses Enterprise Frontier Safeguards (EFS). Pass the customer's user profile ID as the filter, iterate over the result, and read `id` from every item:

```python
client = anthropic.Anthropic()

storages = client.beta.organization.external_storage.list(
    user_profile_ids=["uprof_011CZkZCu8hGbp5mYRQgUmz9"],
)

bucket_ids = [storage.id for storage in storages]
```

The Admin API refers to these buckets as External Storage, and the Python SDK exposes the listing in its beta namespace as `client.beta.organization.external_storage.list`.